**`toolset_name` keeps browser and computer calls apart**

`toolset_name` appears on Claude's calls and resolves overlaps when a Messages API request declares `browser_toolset_20260801` next to other tools. Such a request may include custom tools, other Anthropic-provided tools and any computer use tool version that the chosen model accepts. A member name like `screenshot` can exist on both sides, so route on this field as well as on `name`. These fields mark a capture of the browser viewport:

```json
{
  "type": "tool_use",
  "name": "screenshot",
  "toolset_name": "browser",
  "input": { "tab_id": "tab-2" }
}
```